An organization on Claude Platform may want its newly created workspaces to use Enterprise Frontier Safeguards (EFS) controls, with settings selected once at the organization level. EFS, which is in beta, supports that through an organization-wide setting in the Claude Console called **Policy for new workspaces**. Nothing in EFS setup forces you to define one: the step is optional, and you can skip it and go on to check your setup.